Turning off thinking on the Claude Messages API makes the model begin its answer or first tool call with no reasoning beforehand, and this has a quality cost in tool use. On models that allow it, such as Claude Haiku 5.5 with `thinking.type` set to `"disabled"` or Claude Sonnet 5.5 with `"between_tools"` (both at `high` effort or lower), Claude can skip a tool call that it needs. It can also write a tool call as plain text.